EFS access and EFS on a workspace are two separate things on Claude Platform on AWS. When an organization gets access to Enterprise Frontier Safeguards (EFS), a beta feature, the Compliance API is turned on for that organization, but no workspace gains EFS from this step. Each workspace remains outside EFS until an Organization Admin opens the Claude Console and turns EFS on for it.